No extra request leaves a Claude Desktop session on an LLM gateway when an Auto mode action receives a verdict, the provider's decision on that action. The ask for review is part of the normal request, and the answer is part of the response. That same request carries a description of the session to the provider, with a user name and folder paths among the details. This is how the review by the model provider behind the gateway works.